**Worked example: anatomy of a refusal that keeps the customer**

Anthropic's knowledge-work-plugins repository on GitHub includes the Small Business plugin, whose ticket-deflector skill comes with a reference example named `deny-refund-request.md`. Its customer, Deb Whitaker, is fictional. She wants her money back on a stand mixer bought fourteen months ago, while the business's policy allows returns for 60 days. The example shows how to decline, offer a different remedy and hold on to the customer.

The draft opens by acknowledging the fault with one apology, then reaches the central paragraph:

> Straight answer on the refund: our returns window is 60 days, so I can't refund the mixer. What I can do is better than it sounds — that model has a two-year manufacturer warranty that covers exactly this, motor and gearbox. I file the claim for you, you don't pay anything, and they either repair it or send a replacement unit.

It closes with a request:

> If you can send me a short video of the noise it's making, I'll open the claim today. Usual turnaround is about two weeks.

These lines show the three things the example credits the draft with. First, the no is early and plain. Second, the 60-day window is stated once as the reason, without apologising for the policy twice. Third, the ending gives Deb something she can do next.

Below the signature, the version shown to the owner carries a bracketed note. It states that the refund was declined under the 60-day policy, that the warranty claim rests on the appliance warranty article, and that a redraft is available if the owner wants to make an exception for her.